**Q: I assumed `users/me/...` works for any Zoom app, since `me` just means whoever owns the token. My Server-to-Server OAuth app can use it too, right?**

A: No. The Token + Scope Playbook in the partner-built Zoom plugin (Anthropic's knowledge-work-plugins repository) gives a different rule for each OAuth app type:

- User OAuth apps, which perform per-user actions with user consent, use `users/me/...`.
- Server-to-Server OAuth apps, which do backend automation, should not use `me`. They supply a real userId or email where the endpoint requires one.

The playbook adds that breaking this rule is often the reason for `1001 user does not exist` or "invalid access token" on `users/{id}` calls. For your Server-to-Server app, replace `me` with the actual userId or email.